A media company's agents run long overnight jobs that assemble podcast show notes. The operations developer has just enabled daily session reviews and is tempted to let the server halt misbehaving agents from day one.

In risk detection for self-hosted Claude Managed Agents, that option is automatic pause, and the best practice is to read findings before turning it on. The reason is that a pause stops an agent's running sessions. An overnight job in progress would stop with it, and the agent stays paused until an administrator resumes it.

The developer should first see what risk detection flags for these particular agents, reading each finding's description of the act, its evidence, and its recommended fix. Claude can flag a session by mistake. Automatic pause comes after that review.